**A frame on the phone, none in the browser**

Diego notices that his surf-forecast widget has an outline around it in Claude on his phone but none on the web. He never styled either look, and he wants them to match.

The widget is an MCP App, an interactive interface shown inline in Claude's conversation. The difference comes from a default: when `_meta.ui.prefersBorder` isn't set, content renders borderless on web and bordered on mobile. Setting it to `true` or `false` controls whether the content has a border. To ask for one:

```json
{
  "_meta": {
    "ui": {
      "prefersBorder": true
    }
  }
}
```

If Diego chooses `false` instead, his content runs edge-to-edge with no host padding, and honoring `hostContext.safeAreaInsets`, the pixel insets of the unobscured region, becomes essential.